**Two services, two different 400s on `fallbacks`, identical JSON. Common cause?**

*Both send `"fallbacks": "default"` to the Claude API.*

Compare their beta headers, because either error can come from the header of the server-side fallback beta.

```text
fallbacks: Extra inputs are not permitted
```

This one appears when the request has no accepted `server-side-fallback` beta.

```text
fallbacks: Input should be a valid array
```

This one appears when `"default"` is sent with the `server-side-fallback-2026-06-01` beta.

Sending `server-side-fallback-2026-07-01` from both services fixes both cases. The second service has another way out: it can replace `"default"` with a list of entries. If the first error survives the header change, the platform doesn't take the field, and client-side fallback is the option there.